"Build a tool-using agent" is a Claude API tutorial from Anthropic, organized as five concentric rings. Each ring is a complete program that runs standalone and adds exactly one concept to the previous one. The starting point is a single hardcoded tool call to `create_calendar_event`. From there the program grows into a production-shaped agent that copes with multiple tools, parallel tool calls and errors. The last ring collapses all of that hand-written code into the tool runner, an SDK abstraction that runs the loop for the developer.